**Just experimenting, so I don't want generated decks cluttering my project folder. How do I drop a Skill-made presentation into the temp directory with Python?**

Build the path from `tempfile.gettempdir()` and let the Files API fetch the content. This assumes `client` is your Claude Python SDK client and `file_id` was extracted from the Messages API response after the PowerPoint Agent Skill (`pptx`) ran:

```python
import tempfile
from pathlib import Path

if file_id:
    output_path = Path(tempfile.gettempdir()) / "renewable_energy.pptx"
    file_content = client.files.download(file_id=file_id)
    file_content.write_to_file(output_path)
    print(f"Presentation saved to {output_path}")
```

The `if file_id:` guard skips the download when no ID was found. `client.files.download` retrieves the presentation by its ID, and `write_to_file` stores it as `renewable_energy.pptx` in the system temp directory.